When Claude needs information from CAIS about a client's alternative investments, or about a fund, it asks CAIS's assistant, CAISey, by calling a tool named `ask_caisey`. Anthropic's Claude for Financial Advisors plugin calls this a read of CAIS. The rules that govern it are written in `providers/cais/ask-caisey.md`, which is found on GitHub in the repository anthropics/claude-for-financial-advisors.